**Comparison: remote agents, programmatic agents and software factories at Cursor**

In a Q&A with Anthropic, Michael Truell, co-founder of the AI coding platform Cursor, described three forms of coding-agent work. They differ in what they do and in how far along he said each was.

| Form | What Truell described | Status at the time of the interview |
|---|---|---|
| Remote coding agents | They run for long periods, then return with a video of what they ran and tested | Recent product work at Cursor, enabled by computer use capabilities in new Claude model releases |
| Programmatic use | Agents fix issue-tracker issues automatically, address customer bugs as they come in, upgrade dependencies as needed and patch security issues as they are found | Something Cursor was seeing people do, in addition to interactive use |
| Internal software factories | They are always improving a company's software on autopilot | A trend Cursor was excited to see companies starting on |

Truell also spoke about the models behind this kind of work. Over the 12 months before the interview, he said, models had become capable enough to do longer and longer range work, which was "really consequential" for Cursor. He did not attach that shift to one model version. Because much of the capability to act now arrives inside the models themselves, he saw every release as a moment when new things become possible in the product.

The biggest trend for Cursor, in his words, was "coding agents that can run for hours or days productively and really work with you." He called coding a bellwether for other fields and said the move from asking questions to taking action is fertile ground for people building companies elsewhere.